**Inspecting everything seems like the option with no downside. Is there any cost to letting our forward proxy intercept all Claude Enterprise MCP tunnel connections?**

There is a cost, and it concerns what the proxy gains access to. A TLS-intercepting forward proxy that inspects all of the tunnel stack's connections can read both tokens, the connect token and the setup token. It can also send requests of its own to your MCP servers. Weigh that against the other choice, which is to exempt the tunnel client by excluding `elm.relay.anthropic.com` and `maple.relay.anthropic.com` from interception for the stack's egress addresses. Whichever you pick, keep the `Authorization` header out of the forward proxy's logs.